**Asking a single question with the Claude Agent SDK V2 API**

Sometimes a TypeScript program needs one prompt answered and wants the result handed back directly, with no `send()` call and no loop over `stream()` in its own code. The Claude Agent SDK V2 API covers that one-shot case with `unstable_v2_prompt()`. The hello-world-v2 example in anthropics/claude-agent-sdk-demos demonstrates it through `npx tsx v2-examples.ts one-shot`, and the call itself fits on one line:

```typescript
const result = await unstable_v2_prompt('Question?', { model: 'sonnet' });
```